An Enterprise owner at a design studio, Yusuf, notices that a department head is using Claude for Android with a work account again, although that person's custom role was supposed to block the phone apps. He wonders how the block disappeared.

A mobile app restriction set on a custom role's Restrictions tab can be removed by anyone able to manage roles, even when the restriction applies to that same person. If the department head can manage roles, they could have lifted it themselves. Yusuf can check, because these changes are recorded in the audit logs and in the Compliance API. A removal appears as `org_role_permission_removed` in audit logs and `rbac_role_permission_removed` in the Compliance API. Role restrictions exist only on Enterprise plans.